**Which git configuration applies to a marketplace clone**

A setting stored in a user's own git configuration is not read when Claude Desktop on 3P (third-party inference) clones a git plugin marketplace. This matters to an administrator preparing devices behind a TLS-intercepting proxy, because the configuration that takes effect for the clone is git's system-level one. The program doing the cloning is the device's own `git`, launched by the app.